C-level performance combined with radical simplicity suited a solo founder "writing Bun in 1 year in a cramped Oakland apartment pre-LLM," even though the simplicity carried known tradeoffs. That reasoning led Jarred Sumner to pick Zig for Bun. The project's situation had changed by 2026: according to Anthropic's July 2026 guide to code migrations, the Bun command-line interface saw more than 10 million downloads a month and had extensive use within Claude Code.